A junior counsel at a logistics company has found a problem clause in a supplier contract and knows it is above her authority, but "send it up to leadership" doesn't tell her whose inbox to use. The escalation-flagger skill in Anthropic's claude-for-legal commercial-legal plugin addresses this by telling Claude to name a specific approver, either a person or a role, drawn from the team's practice profile at `~/.claude/plugins/config/claude-for-legal/commercial-legal/CLAUDE.md`. "Escalate to legal leadership" is exactly the answer the skill rules out.

Sometimes the escalation matrix in that profile, the table of who can approve what, names nobody for the case. Claude is then instructed to say so and point to the general counsel (GC): "The escalation matrix doesn't cover [situation]. Suggest asking [GC name] who owns this."